A QA tester notices that conversation IDs in a shared agent deployment are short, guessable strings like `demo`. She wants to check what happens if a second team sends a message to the first team's conversation, or if someone sends no credentials at all.

In the Kubernetes tier of the Claude Agent SDK hosting cookbook (anthropics/claude-cookbooks), sessions have owners. The gateway records the tenant that created a session in Redis and checks it on every subsequent request. If the demo tenant `alice` creates session `demo`, the same call made with `$BOB_TOKEN` returns:

```
403 {"detail":"session belongs to another tenant"}
```

A request carrying no token returns `401`. Her two tests therefore have distinct expected results: 403 for a valid token belonging to a different tenant, and 401 for a missing token.